**applying-brand-guidelines (claude-cookbooks example skill)**

`applying-brand-guidelines` is an example custom skill in Anthropic's `anthropics/claude-cookbooks` GitHub repository, defined in `skills/custom_skills/applying-brand-guidelines/SKILL.md`. A skill is an organized package of instructions, executable code and resources that gives Claude a specialized capability. This one applies consistent corporate branding and styling to the documents Claude generates, covering colors, fonts, layouts and messaging. Its sample brand is a made-up technology solutions company, Acme Corporation, with the tagline "Innovation Through Excellence".